**Q: I assumed I had to ask Anthropic through some separate channel before I could use Claude models on Amazon Bedrock. Is that how access works?**

The request is made on the Amazon Bedrock side. To get access to Claude models in Amazon Bedrock, you request Claude model access in the Amazon Bedrock console. That same console is where anyone getting started with Claude in Amazon Bedrock begins, so you don't need to hunt for a different entry point: visit the Amazon Bedrock console and put in your request for Claude model access from there.